Dropping failed thinking blocks is the opt-in (beta) alternative to rejection under the Claude API's preserved-thinking check, which ties each thinking block to the conversation that produced it on the models that run it. The dropped blocks are not billed. Two other costs can follow, however. The messages cache changes from the dropped block onward, so that part of the prompt cache is lost, and the model may think again to rebuild the reasoning. A session can end up costing more as a result.